**How do I turn on security-guidance for everyone working in our repo?**

*I'd like to commit one setting and be done. Does that work for the team's Claude Code sessions?*

It takes the committed setting plus one command per person. To enable the security-guidance plugin in the local Claude Code sessions your teammates start in the repository, declare it in the project's checked-in `.claude/settings.json`:

```json
{
  "enabledPlugins": {
    "security-guidance@claude-plugins-official": true
  }
}
```

Each teammate then runs this command once per clone:

```text
claude plugin install security-guidance@claude-plugins-official --scope project
```

Since the step is per clone, someone with two clones of the repository runs it in both. This setup applies to local sessions.